**At the end of a measured latency search on our Claude API workload, how exactly is the final pick computed?**

You make the same selection twice. A measured latency search weighs many speed changes on your eval, and a configuration is eligible when it clears the quality bar, holds any limit on a second wait and fits the cost limit per task. First, take the fastest eligible configuration on your chosen wait among those costing no more per task than the baseline, which is your current setup. Then take the fastest among every eligible configuration. Report both results side by side. When the cost limit is no higher than today's cost, one configuration fills both slots, and the report should say so.